**Comparison: monitors, worktrees and cloud environments in Claude Code**

Three Claude Code mechanisms put work somewhere other than the foreground of the current directory. Each changed in April 2026.

| Need | Mechanism | Release |
|---|---|---|
| A plugin watches something in the background | `monitors` manifest key | 2.1.105, April 13, 2026 |
| Claude moves to another checkout of the same repository | `path` on `EnterWorktree` | 2.1.105, April 13, 2026 |
| Work runs in a remote session | Auto-created cloud environment | 2.1.101, April 10, 2026 |

**Monitors** were for plugin authors. The `monitors` key sat at the top level of the plugin manifest, and arming was automatic, at session start or on skill invoke.

**Worktrees** are additional working directories of a git repository. With the `path` parameter, the `EnterWorktree` tool switched into an existing one belonging to the current repository. Housekeeping improved in the same release: stale agent worktrees whose PR had been squash-merged were removed, where earlier versions left them in place indefinitely.

**Cloud environments** back remote-session features such as `/ultraplan`. Those features had required web setup first, and 2.1.101 replaced that step by creating a default cloud environment automatically. Access still depended on the account. Where an org or auth setup couldn't reach Claude Code on the web, plan mode hid its "Refine with Ultraplan" option from that release on.